A robotics startup's engineer earlier blocked a file-sharing host for Claude on one port and one path, and now wants the rule to cover everything on that host. Listing thousands of ports is unnecessary. In the Claude Tag API (beta, Claude Enterprise organizations only), a domain entry is a Bundle's allow or block rule, and `null` in its `match` means "every".

```json
{
  "match": {
    "hosts": ["files.example.com"],
    "ports": null,
    "methods": null,
    "path_patterns": null
  },
  "action": {"type": "block"}
}
```

Sending `null` for `methods` matches every method, and `null` for `path_patterns` matches every path. Ports work differently: `ports` set to `null` matches every port only in a block entry. An allow entry's `ports` must be a list, such as `[443]`.